# Why a server that works on a laptop is not yet an Inference hooks endpoint

A developer in a Claude Enterprise organization can write a working AI security server (the service Anthropic asks for allow or deny verdicts under Inference hooks) with Python's standard library alone:

```python
from http.server import BaseHTTPRequestHandler, ThreadingHTTPServer


class VerdictHandler(BaseHTTPRequestHandler):
    protocol_version = "HTTP/1.1"  # keep the connection open between verdicts

    def do_POST(self):
        # Drain the body; transcripts can be megabytes.
        self.rfile.read(int(self.headers.get("Content-Length", 0)))
        verdict = b'{"action": "allow"}'
        self.send_response(200)
        self.send_header("Content-Type", "application/json")
        self.send_header("Content-Length", str(len(verdict)))
        self.end_headers()
        self.wfile.write(verdict)


ThreadingHTTPServer(("", 8000), VerdictHandler).serve_forever()
```

Started with `python server.py`, it answers each `POST` with status 200 and `{"action": "allow"}`, which is a valid allow verdict. Three gaps remain before it is useful.

| On the laptop | What Anthropic requires |
| --- | --- |
| Listens on port 8000 | A public `https://` URL, for example through a TLS-terminating reverse proxy on a host you control |
| Reached at `localhost` or a home-network address | A publicly routable host |
| Trusts every caller, signed or not | Signature verification before you enforce |

The shortcuts for the second row all fail. A URL whose host is `localhost` or an IPv6 address is refused. Private, loopback, and carrier-grade NAT ranges are refused when Anthropic connects. Publishing the laptop through ngrok or a similar reverse-tunnel service doesn't help either, because Anthropic's network policy blocks those hosts. The server has to live on a domain you control.

Once it does, an administrator sets the public URL as the endpoint and runs **Test connection**, whose result reports the allow verdict that came back from this code. That result confirms the round trip only. The third gap is still open until signature checks are added.